Each quarter a consulting firm's controller splits software costs among practice groups. Since the firm left Claude Enterprise she has been dividing the Claude portion by headcount, and partners are asking for figures based on real use.

The firm runs Claude Desktop on 3P, so inference goes through a third-party provider such as Amazon Bedrock, Google Cloud's Agent Platform, or Microsoft Foundry. Cost attribution tools differ by provider, so she needs to check what her firm's provider offers. How people authenticate matters too: per-user sign-in gives each user an identity at the provider, and shared keys don't.

If the firm manages the app with the web-based Enterprise Admin Console, there is a second place to look. The console has optional usage analytics. It's off by default, so an admin has to turn it on.